**Q: After creating a Managed Agents session with overrides, how can I tell what config it really has, and which agent it came from?**

The create response answers both. In Claude Managed Agents (beta), the returned `agent` object shows the resolved configuration, with the per-session changes from `agent_with_overrides` already applied. Its `id` and `version` continue to identify the base agent and version that the overrides were applied to, so the session can be traced back. In the Python SDK:

```python
session = client.beta.sessions.create(
    agent={
        "type": "agent_with_overrides",
        "id": agent.id,
        "model": {"id": "claude-sonnet-5-6"},
    },
    environment_id=environment.id,
)
print(session.agent.model.id)  # overridden value
print(session.agent.id, session.agent.version)  # base agent
```